**Decision guide: keep or turn off per-request spans for a Message Batch**

The Claude API emits an OpenTelemetry `anthropic.messages.create` span when it processes a request in a Message Batch. A large batch can send many of them, so it's worth deciding before creating the batch whether they are wanted.

**Keep the spans when** you want per-request detail such as token usage. They resemble the API's regular Messages span and include `anthropic.response.service_tier`, the tier that served the request as reported in the response's `usage.service_tier`.

**They won't help when** your analysis needs a parent span, `user.id`, or the request span attributes. Batch request spans are parentless, have no `user.id`, and keep only `error.type` from the request span attributes. They also never have `anthropic.request.service_tier`. On an ordinary Messages span, that attribute copies the request's `service_tier` and is absent only when the request doesn't set it.

**Consider your destination's capacity.** If it can't keep up, the API drops batch request spans before the spans for your other requests. A view built on batch spans can then be incomplete.

**Turn the spans off when** you don't need them for a given batch. Send that batch's create request with a `traceparent` header whose sampled flag is off:

```
traceparent: 00-4bf92f3577b34da6a3ce929d0e0e4736-00f067aa0ba902b7-00
```

If the application creates the batch through the Anthropic SDK, the flag follows the application's sampler, so the sampler's decision for the create request determines it.